`tool_choice={"type": "any"}` requires Claude to call one of the provided tools, and strict tool use, enabled with `strict: true` on each tool definition, makes the inputs match the tool's schema. Combined in one Claude API request, they guarantee both outcomes. The pairing needs a model that accepts forced tool use, such as Claude Opus 5, without manual extended thinking. Claude Fable 5.2 and 5.1, Mythos 5.2 and 5.1, Opus 5.6 and 5.5, and Sonnet 5.6 and 5.5 return a 400 error for `any`.